**Q: My embedded Zoom meeting is just a black box. Where do I even start looking?**

For a black or blank UI, the decision tree in the Zoom plugin's Meeting SDK preflight runbook (partner-built, in Anthropic's knowledge-work-plugins repository) points to three checks.

CSS and z-index come first in its list: global resets can break Zoom layouts, and overlays can hide the meeting container. The second is an integration mode mismatch, meaning APIs from Web Client View (`ZoomMtg`) and Web Component View (`ZoomMtgEmbedded`) have been mixed. The third is join payload field hygiene: pass only valid values, leave out undefined optional fields, and keep the meeting number as a string of digits.